AWS publishes the setup guide that Amazon Bedrock customers follow for Enterprise Frontier Safeguards (EFS), a beta on that platform. Its address is https://docs.aws.amazon.com/bedrock/latest/userguide/anthropic-efs-enterprise-data-controls.html. The guide supplies the steps for setting up EFS, and it is also the reference for three further topics on Bedrock: storage, keys, and Safety Cases. One document from AWS therefore serves all four needs.